A crossword-clue generator exposes three sliders in its editor panel so puzzle setters can tune how adventurous Claude's suggestions are. Each slider's position goes into every request. With `anthropic-version: 2026-10-21`, all of those requests return a 400 error, even after "reset to defaults."

The sliders map to `temperature`, `top_p`, and `top_k`, the sampling parameters that Claude API version `2026-10-21` removes. Sending any one of them in a Messages request or a Message Batch request is an error, and a default value is rejected just like a custom one. The fields have to be absent:

```json
{
  "model": "claude-opus-5-6",
  "max_tokens": 1024,
  "messages": [{"role": "user", "content": "Write a clue for ORBIT."}]
}
```

The latest major SDK and CLI versions have dropped the three parameters as well, so the sliders have nothing left to bind to.